Wen, a platform engineer, wants the Linear agent to have a stored credential and a second agent to work with. He asks how new pieces get created and how the server learns their IDs.

In the Linear × Claude Managed Agents quickstart from anthropics/claude-quickstarts, each new resource is one more file: `memory_stores/<name>.yaml` for a memory store, `vaults/<name>.yaml` for a vault that holds a credential, or another `agents/<name>.md` for an agent. He then applies them with the `ant` CLI, naming whichever of these directories exist:

```bash
ant apply --yes agents environments memory_stores vaults
```

The command creates each resource and records it in `claude-lock.json`. Wen then reads the new ID in `src/resources.ts`, the same way the existing agent's ID is read there.